`/v1/tunnels` on the Claude API is the route that new MCP tunnel integrations should use. Requests to it carry a WIF token with the `workspace:manage_tunnels` scope and this beta header:

```
anthropic-beta: mcp-tunnels-2026-06-22
```

It supersedes the Admin API's Archive Tunnel Certificate endpoint, a beta endpoint under `/v1/organizations/tunnels` that is deprecated and will be removed after a migration window. The older endpoint's header value, `mcp-tunnels-2026-05-19`, and its scope, `org:manage_tunnels`, belong to existing integrations.